**The `resource` argument of `AnthropicFoundry`**

`resource` is a constructor argument of `AnthropicFoundry`, the Foundry client in the Anthropic Python SDK. Its value is a string that names the developer's Foundry resource, such as `"my-resource"`. The argument appears next to the credentials, whether the client authenticates with an API key through `api_key` or with Azure AD (Microsoft Entra) through `azure_ad_token_provider`.

```python
from anthropic import AnthropicFoundry

client = AnthropicFoundry(
    api_key="...",
    resource="my-resource",  # your Foundry resource
)
```